No Claude API inference request should still be carrying an end customer's old user profile ID at the moment you remove that profile. How you get there depends on the customer. If they've left, quit sending the ID. If they stay on after an erasure request, give them a newly created profile and send its ID instead. When you offer such a customer zero data retention (ZDR), read Anthropic's rules on replacing a user profile first. For workspace-attached profiles, consult the workspace procedure before switching or deleting. Only then call `DELETE /v1/user_profiles/{id}`.